A ferry-timetable service generates its schemas with a web framework, which marks "may be empty" fields in its own style. Everything runs on Claude Haiku 4.5 (`claude-haiku-4-5-20251001`), so the developer sees little reason to touch lines like this one:

```json
{ "type": "string", "nullable": true }
```

`nullable` is an OpenAPI keyword, not part of JSON Schema. Structured outputs, the Claude Platform feature that constrains responses to a JSON schema, accepts most such nonstandard keywords on Claude 5.5 and earlier models. They should not be relied on, because later models return an error. The timetable service would break once it names a later model.

A type array allows `null` without the extra keyword:

```json
{ "type": ["string", "null"] }
```

On Claude 5.5 and earlier models, each property written this way counts toward the limit of 16 union-type parameters per request.